Hitting a plan usage limit or a rate limit in the middle of a Claude Code plugin eval does not stop the suite. `claude plugin eval` carries on to the end, and in v2.1.299 and later each run that ended with the limit error gets a score of 0 with no grading. The exit status is non-zero. Even though those runs were never graded, the suite is not marked `partial`.